Connecting Claude Code to the Honeycomb MCP server has a dedicated command. The Honeycomb plugin, an observability plugin in the Claude plugin marketplace designed as a complement to that MCP server, supplies it alongside its skills and agents. To set up the connection, the command to use is the following:

```
/honeycomb-setup
```